A question about TLS, mTLS, or certificate handling in MCP goes to the Transports Working Group. One about a server's identity, its provenance, or trust signalling goes to the Server Card / Registry efforts. Neither kind is handled by the Model Context Protocol's Authorization Interest Group, which names transport security and server identity as subjects outside its scope.